**Five checks on a drafted legal reply**

A templated legal reply should go to the user for review before it is sent, and it should meet five standards. Its recipient gets clear next steps. Dates, deadlines and obligations are specific. Every legal element required for that type of response is present. Suitable disclaimers or caveats appear. The tone is professional and clear, and not overly legalistic for business audiences. Anthropic's Legal Productivity Plugin sets these standards for Claude in Step 5 of its `/legal-response` skill, where the gathered details are used to fill in the template.